"Tips for Writing Simple Commands" closes `simple-commands.md` in the command-development skill of Anthropic's plugin-dev plugin with seven points for Claude Code slash commands. Start basic, with a single responsibility and a clear purpose. Add complexity gradually, beginning without frontmatter. Test incrementally to verify that each feature works. Choose a descriptive name that indicates the command's purpose. Document arguments by always using `argument-hint`. Provide examples that show usage in comments. Handle errors by considering missing arguments or files.